When two or more cells end up in the same droplet, the result is a multiplet. Finding and removing multiplets is the job of scDblFinder, scrublet or DoubletFinder, the tools listed for doublet detection in the guidelines of the single-cell-rna-qc skill. That skill, from the bio-research plugin in Anthropic's knowledge-work-plugins repository, advises running this step on all droplet-based single-cell data, although its quality control workflow leaves the step to those other tools.